No web fetch, no raw `gh`, no other MCP servers and no file edits: these limits apply while Claude searches for duplicate GitHub issues in the anthropics/claude-code repository. GitHub access goes through `./scripts/gh.sh`, and the only other permitted tool is the comment script that posts duplicates, `./scripts/comment-on-duplicates.sh`. Because the work is split among agents, Claude is told to pass these rules on to them. The restrictions come from the notes in the dedupe command, `.claude/commands/dedupe.md`.